Workload type suggests which Claude model fits. High-volume, latency-sensitive jobs such as routing, extraction and classification point to Claude Haiku 5.5. The best combination of speed and intelligence describes Claude Sonnet 5.6. Long-running agentic coding and knowledge work match Claude Opus 5.6. Demanding reasoning and long-horizon agentic work match Claude Fable 5.2 and Claude Mythos 5.2. These characterizations accompany the executor entries in the model compatibility list of the advisor tool, a beta Claude API feature that lets the working model (executor) consult another model (advisor) for strategic guidance.